Two features are on the roadmap of a screenwriting tool built on the Claude API. One is a chat panel where writers ask about their script. The other is an agent that reads the script in a sandbox and writes out a scene breakdown. The developer expects to build separate document handling for each.

The Files API serves both. On the Claude API its status is Available for the Messages API and Available for Managed Agents, and each covers all models.

The chat panel refers to the uploaded script's `file_id` in a `document` block of a Messages API request. The agent runs under Managed Agents, where the upload is mounted in the session's sandbox as a read-only session resource under `/mnt/session/uploads`. A breakdown that the agent writes to `/mnt/session/outputs/` can be downloaded with the Files API. The original upload cannot be, since it has `"downloadable": false`.